Which mistakes should an assistant point out after the fact? A useful test for Claude Opus 5 is whether the error would alter the user's code, conclusions or decisions. A prompt can tell the model to state those corrections in brief, plain terms and carry on, and to repair inconsequential slips silently. The guidance helps in user-facing products because Claude Opus 5, compared with earlier models, more often comments on fixes to what it said before, a behavior known as correction narration.